A marina-management company offers berth availability through an MCP server. Today every customer's Claude agent signs in as a borrowed "robot" staff user, so the logs cannot show which agent moved a booking. The team wants each agent to sign in as itself.

Claude Managed Agents covers this with workload authorization grants, a beta feature available by request. A grant is a short-lived JSON Web Token (JWT) that identifies an agent and its organization, so the agent obtains access under its own identity. The setup belongs to the team that runs the MCP server. Anthropic sends the grant to the token endpoint of the company's OAuth authorization server, which verifies the grant and returns an access token for the MCP server. At the MCP server, that access token is validated like any other.